**Code review: a learner's Stage 1 changes in the Agent SDK workshop**

A learner working on the Python exercise `01-guided-demo` in Anthropic's `anthropics/agent-sdk-workshop` repository asked for a review after attempting Stage 1, the stage at which the agent first becomes able to look things up. Their working copy showed changes in three places.

**`config.py`: partly correct.** The learner had turned on two switches together:

```python
ENABLE_TOOLS = True
ENABLE_SUBAGENTS = True
```

This is the right file, and the only one that the demo expects anyone to edit. However, its three booleans (`ENABLE_TOOLS`, `ENABLE_SUBAGENTS` and `ENABLE_MEMORY`) are meant to be flipped one at a time. Stage 1 calls for `ENABLE_TOOLS` alone, so the second line should go back to `False` for now. If the learner wants extra work later, `config.py` also holds stretch goals.

**`agent.py`: revert.** The learner had altered the `build_options()` function. `agent.py` is the demo's entry point, and `build_options()` carries the main lesson, but it is there to be read. Restore the original and study it.

**`mock_data/*.json`: revert.** One JSON file had been modified. These files hold fictional data and stay untouched. They cover Ironvane Freight Systems (supply chain software, with a recent leadership change), Tinplate Merchant Systems (a high-growth, mid-market fintech that is not yet profitable) and Bucklefern Commerce Holdings (a mature public company with slowing growth).

**Suggested reading.** Stage 1 is the time to look inside `tools.py`, which defines the research tools using the `@tool` decorator.